**Turning off the progress bar, spinner tips or spinner words in Claude Code**

Users who want a quieter Claude Code terminal gained individual off switches in release 2.1.333. The words shown in the spinner and at the end of a turn moved into a built-in mod. Spinner tips, the `/radio` command, the tab title's busy mark and the terminal progress bar (which since that release tracks the tab's busy status) became built-in plugins. Any of them, the mod included, can be disabled by opening `/plugin`.